**Q: Someone told me the MCP Connections - Automations.app plugin can check whether a "read-only" MCP tool really behaves that way before I approve access. True?**

True, going by the plugin's Claude marketplace listing. The skill is called mcp-read-only-tool-review, and it reviews MCP tools for actual read-only behavior. That is one of four points it examines; the others are downstream effects, sensitive results and account isolation. Timing is part of the description too: the review takes place before narrowly scoped access is approved, so it is meant to come ahead of the approval decision. Automations.app made the plugin, which offers 12 MCP connection skills in total and lists scoped agent access among the areas they cover.